Suppose you have local commits that aren't on the remote yet and want a parallel Claude Code session, running in its own git worktree, to build on them. The default base is the remote's default branch, which lacks those commits. Add this to your Claude Code settings so new worktrees start from your local `HEAD`:

```json
{ "worktree": { "baseRef": "head" } }
```

The option being configured here is `worktree.baseRef`, written as a `baseRef` key under `worktree`.